**If linking a cloud account to Anthropic begins with typing in an account ID, what stops someone from claiming an account that isn't theirs?**

The ID alone doesn't complete the link. Linking an AWS account, Google Cloud project, or Azure subscription has three parts. First, your organization enters the account's ID in the Verification Portal, which is where organizations request Anthropic's programs. Next, an admin of that account runs a short setup inside the cloud. Finally, the portal checks the result.

The middle step supplies the proof. Only someone who administers the account can run the setup, so a completed link shows Anthropic that the account belongs to your organization. If you aren't an admin yourself, you'll need one involved.